**Which plans have Claude Tag, and is it out of beta?**

As of October 2, 2026, Claude Tag was still in beta, and the beta was on Claude's Team and Enterprise plans. Anthropic gave that status in the changelog entry announcing that Claude Tag works in Slack group DMs, where a few people can share a task with Claude without creating a channel. The entry carried a Beta label, named Slack as the surface, and listed Team and Enterprise as the two account types. For access and settings, Anthropic pointed readers to its docs.